"It says completed, so why can't we publish?" The question comes from an architecture firm's intern, who wired a ship button for a site-report plugin to the check's finishing.

In the Plugins API, a content scan that is `completed` can still block a version. Only `pass` and `warn` let it through. The two blocking results of a completed scan need different handling.

With `fail`, the `reason` field of the `content_scan` object gives the main concern. The firm either changes the files and stores a new version, or accepts the concern by allowing the failed scan in claude.ai.

With `unknown`, the step is to store a new version. If that one also reads `unknown` and there is nothing to change in the files, the firm contacts support. Content scanning counts as on unless the firm knows that it is off.